Imagine a resolved event reaching your server before the opened event for the same ban. Code that follows arrival order would mark the Claude API user profile as banned after the ban ended. Reading the profile's current state with `GET /v1/user_profiles/{id}` avoids the mistake, since the profile is updated before an event is sent and so reflects that change or something newer. Late or out-of-order arrival is possible for user profile events in the organization webhooks beta, whose delivery isn't live.